**Trying to jolt a frozen coach back to life**

A fitness app's agent stops while building a twelve-week training plan. The developer's habit for stuck sessions is to fire a halt signal and then send new instructions, so this TypeScript call goes out:

```ts
await client.beta.sessions.events.send(sessionId, {
  events: [{ type: 'user.interrupt' }],
});
```

The call succeeds, but the session stays as it was and the event list shows nothing new. The Claude Managed Agents session is paused at its budget cap. `user.interrupt` is among the settle events, the few event types a capped session still accepts, so no error appears. With all threads paused at the cap, however, the interrupt is ignored: it changes nothing, is never persisted and does not appear in the event list. To continue, raise the budget above the consumed list cost or remove it with `"budget": null`.